`browser_state` blocks in the browser use tool (`browser_toolset_20260801`) are bounded in both count and content by the Claude API. One block can list up to 100 tabs and up to 200 state changes. Each `tab_id`, `title`, and `url` is limited to 4,096 characters and cannot contain control characters, newlines included, or Unicode line or paragraph separators. These checks are a minimum rather than a defense: a page-supplied title or URL that passes them is still untrusted text that Claude will read.